**`next_page` field names and end values by SDK language**

`next_page` is the pagination value in a response that lists a Claude Managed Agents (beta) session's events. When rebuilding the state of workflow runs (executions of agent-written, multi-agent programs), send it back as `page` and repeat until it's missing or empty. The field is called `next_page_` in Ruby, `nextPage` in Java and PHP, and `NextPage` in C# and Go. The empty value is `null` in JSON, `None` in Python and Rust, `nil` in Ruby, `Optional.empty()` in Java, and `""` in Go.